**Q: I've been through what feels like every fix and my card still won't go through for Claude. Who do I escalate to?**

Contact Anthropic's support team once the troubleshooting steps are exhausted. Before you do, confirm that you've covered them all: the billing address and origin country are supported billing locations and match each other, the billing address matches your bank's records, any required 3D Secure (3DS) authentication was completed, the payment method is an accepted one, and funds cover the total amount. You should also have retried later or with another payment method and asked your issuing bank about the decline. If the Claude payment still fails after all that, the support team can assist further.